**Two weeks of hourly Claude usage: does that fit under the bucket cap?**

*Planning a chart with one point per hour across 14 days, from `/v1/organizations/usage_report/messages`.*

It doesn't fit. Fourteen days at one-hour resolution is 336 time buckets, and the ceiling for `1h` is 168, exactly seven days. On this endpoint of the legacy Usage and Cost API, the maximum depends on the granularity you set with `bucket_width`:

| Granularity | Maximum buckets |
| --- | --- |
| `1d` | 31 |
| `1h` | 168 |
| `1m` | 1,440 |

The same 14 days at `1d` need only 14 buckets, well within 31. The legacy API supports Claude Console organizations and needs Admin API credentials. New integrations should use the Usage and Cost Analytics API, which is in beta.